An organization that never uses Cowork or Office Agent still receives those metrics on each user-activity record, filled with zeros, so a parser does not meet a `null` object for an unused product. The one absence to handle concerns Chat and Cowork unified (claude.ai chat with Cowork's features), whose fields are omitted where a deployment doesn't offer it. These rules govern the per-product metric objects of the Claude Enterprise Analytics API.